Session budgets in Claude Managed Agents (beta `managed-agents-2026-04-01`) are hard spend caps, and three rules govern them. They are list-priced, so spending is counted at list prices. They are USD only, so `currency` takes `"USD"` and nothing else. They are create-only, so the `POST /v1/sessions` request that creates a session is the single place where a budget can be attached to it. The `amount` is in cents, which makes this a $25.00 cap:

```json
"budget": {
  "type": "limit",
  "max_list_cost": { "amount": "2500", "currency": "USD" }
}
```